A maintenance programmer inherits a years-old Zoom Phone integration at an insurance brokerage. Comparing the code with Zoom's documentation, she finds that the fields controlling where calls are sent have different names in different places, and she cannot tell whether her predecessor made a mistake.

The Zoom Plugin, a partner-built Claude plugin in the anthropics/knowledge-work-plugins repository, warns about this under "Drift watchpoints" in its phone skill reference, `call-handling-patterns.md`. For the Zoom Phone call handling API, it states: "Routing field names differ between docs sections and old implementations." The mismatch she sees is therefore a known kind of drift.

A second warning concerns fixed value lists: "Enum/action values may evolve." Any such values hard-coded in the inherited integration could change over time. Alongside both warnings, the reference advises keeping a server-side validator that rejects malformed call-handling payloads before the API call.